For a public library's reading-recommendation assistant on Claude Sonnet 5.5, the obvious backup looks like the previous version, Claude Sonnet 5. The developer assumes that models in one family share their reasoning.

They share it in one direction only. Claude Sonnet 5.5 reads Claude Sonnet 5's `thinking` blocks, but Claude Sonnet 5 does not read Claude Sonnet 5.5's. Besides Claude Sonnet 5.5 itself, the only readers are Claude Opus 5.5, Claude Fable 5.2, Claude Mythos 5.2, Claude Opus 5.6 and Claude Sonnet 5.6, on every platform that offers both models.

A server-side fallback to Claude Sonnet 5, or a move to any other unlisted model, still returns 200 from the Claude API. The blocks are left out of that request and, with the preserved-thinking beta header, reported as `model_binding_mismatch`. A backup from the list of five keeps the reasoning.